**Undoing a bad edit in Claude Code**

If Claude has changed files in a way you don't want during a Claude Code session, you have two ways back: ask Claude to undo the change, or hit `Esc` two times to rewind to an earlier state. Rolling back is possible because Claude Code snapshots the files Claude edits, and these snapshots are known as checkpoints. Don't count on them for everything. Files that are symlinked or hard-linked are skipped during a restore, and anything other than a file change falls outside what checkpoints cover.